**Q: My understanding is that in QuickDesign videos the prompt always beats the reference picture. If I write "mouth is now empty", the crystal disappears, right?**

Not reliably. The QuickDesign skill's narrative-arc reference says a segment's action description does implicitly cover prop and accessory state, because Seedance follows the prescribed action: "she bites the crystal" puts the crystal in the shot. The exception is a conflict with the reference image, and there the reference image wins. According to the skill, Seedance (QuickDesign's CLI offers Seedance 2.0) treats the reference as a strong visual anchor, not just a style hint. A line like "mouth is now empty — no crystal visible" therefore cannot reliably override a reference showing the crystal in the mouth.